**Q: If the real issue for my K–5 students looks like decoding, how is that supposed to show up in the plan from Claude's differentiation skill?**

When the primary barrier appears to be decoding or fluency, Anthropic's `k12-lesson-differentiation` skill tells Claude to add a flag to the ELA teacher plan under BELOW TIER, the part covering below-level students. The skill's ELA reference gives this example wording:

> "⚠ Foundational literacy note: If students cannot read this text aloud fluently, comprehension scaffolds will not close the gap — the prerequisite need is decoding/fluency intervention delivered separately. Read-aloud is an appropriate access bridge while that support is in place, not a substitute for it."